A healthcare analyst, Ines, was caught off guard when a regulator ruled on a company she follows. She wants a forward view of the dates that could settle whether her investment arguments are right or wrong.

The thesis-tracker skill in Anthropic's anthropics/financial-services repository (equity-research plugin) calls such events catalysts. It defines them as upcoming events that could prove or disprove an investment thesis, and gives earnings, product launches and regulatory decisions as examples. Catalysts are named when a thesis is first created, and step 4 of the skill's workflow tracks them in a catalyst calendar, a table with four columns:

```
| Date | Event | Expected Impact | Notes |
|---|---|---|---|
| | | | |
```

For Ines, a pending regulatory decision would take one row, holding its date, the event itself, the impact she expects and any notes.